**Q: How do I wire Claude's browser or computer use tool to an actual machine? Is there SDK help, and does it include the browser?**

There is SDK help in two languages. The Anthropic Python SDK and TypeScript SDK include classes called the browser and computer use SDK toolsets. Their job is the connection: they link the browser use tool (Claude navigating, reading and interacting with webpages) to a browser, or the computer use tool (screenshot, mouse and keyboard control) to a desktop.

The environment itself is not part of the package. You supply the browser or desktop, and the toolset classes connect Claude's tool to it.